A conference-room kiosk runs meetings all day, and the engineer maintaining it needs a routine that releases everything once each call finishes. The Zoom plugin's Custom UI example for the Zoom Meeting SDK on Windows (anthropics/knowledge-work-plugins) supplies a `Cleanup()` function for meeting end. It removes the video elements, then the video container, the share render that shows shared screens, the Custom UI manager and finally the window. Each of the four pointers is checked for null first and reset to `nullptr` afterwards.

```cpp
void Cleanup() {
    if (pVideoContainer) {
        pVideoContainer->DestroyAllVideoElement();
        pCustomUIMgr->DestroyVideoContainer(pVideoContainer);
        pVideoContainer = nullptr;
    }
    if (pShareRender) {
        pCustomUIMgr->DestroyShareRender(pShareRender);
        pShareRender = nullptr;
    }
    if (pCustomUIMgr) {
        DestroyCustomizedUIMgr(pCustomUIMgr);
        pCustomUIMgr = nullptr;
    }
    if (hMyWindow) {
        DestroyWindow(hMyWindow);
        hMyWindow = nullptr;
    }
}
```